Will a set of Claude requests submitted at 6 p.m. for asynchronous processing be done by 9 a.m. the next day? It probably will, because most such jobs finish in no more than 1 hour. The 15-hour gap is still shorter than the longest time processing may take, which is 24 hours, so the deadline isn't guaranteed. Both durations belong to the Message Batches API, the Claude feature that runs Messages API requests in batches.